An events technician is extending a Windows app so that an outside video feed from a concert stage can be brought into a session. She needs to learn whether attaching, starting, stopping and detaching that feed worked.

The Zoom Video SDK calls this an incoming live stream, and its event class `IZoomVideoSDKDelegate` has five callbacks for it. In the Windows reference of the Zoom plugin for Claude (anthropics/knowledge-work-plugins), each begins with `bool bSuccess`. Four also receive the stream key ID, while the status response receives a list of `IncomingLiveStreamStatus` instead.

```cpp
void onBindIncomingLiveStreamResponse(bool bSuccess, const zchar_t* strStreamKeyID) override {}
void onUnbindIncomingLiveStreamResponse(bool bSuccess, const zchar_t* strStreamKeyID) override {}
void onStartIncomingLiveStreamResponse(bool bSuccess, const zchar_t* strStreamKeyID) override {}
void onStopIncomingLiveStreamResponse(bool bSuccess, const zchar_t* strStreamKeyID) override {}
void onIncomingLiveStreamStatusResponse(bool bSuccess,
    IVideoSDKVector<IncomingLiveStreamStatus>* list) override {}
```

Live stream status changes are a separate event, delivered through `onLiveStreamStatusChanged`.